`ccr_routine_tags_updated` is a Compliance API activity type, returned by `GET /v1/compliance/activities`, that records a change to the tags on a Claude Code routine. The apps also call a routine a scheduled task. The change can set or alter the value for some tag keys, or remove the value for others. The `scheduled_task_id` string identifies the routine and looks like "trig_01HX...".